Whether a Microsoft Foundry application can attribute its Claude requests to end customers depends on where the deployment is hosted. A deployment hosted on Anthropic qualifies, and other Foundry deployments don't. Check the hosting before registering customers or linking organizations. The feature that carries this condition is user profiles, the per-customer records whose IDs are sent with requests to attribute them.